Nested `BaseModel` classes are allowed inside the Pydantic model that a Python program gives to `client.messages.parse()` as `output_format`. This method of the Anthropic Python SDK requests structured outputs, meaning a Claude response that follows a JSON schema. Below, `Payload` holds `message`, `APIError` holds `code` and `detail`, and `Metadata` holds `request_id`. All three serve as field types of the top-level `APIResponse`.

```python
from pydantic import BaseModel


class Payload(BaseModel):
    message: str


class APIError(BaseModel):
    code: str
    detail: str


class Metadata(BaseModel):
    request_id: str


class APIResponse(BaseModel):
    status: str
    data: Payload
    errors: list[APIError] | None = None
    metadata: Metadata
```